A civic-tech volunteer has two jobs for the Claude API: extracting votes from decades of city council minutes, and writing a short history of one zoning dispute. She wants a strong model to direct cheaper ones on both.

That design is the orchestrator: a frontier model plans and delegates bulk work to cheaper workers. It buys something only when there is bulk to hand off, meaning many independent pieces, ideally too many for one context window. The minutes qualify. On work larger than any context window, it cost about half as much as the frontier model solo, for a lower score.

The zoning history does not qualify. Work that is one dependent chain, or fits a single context, pays for a plan, a handoff and a merge that one model gets for free. In every such case Anthropic measured, the coordinator's model alone at lower effort came out ahead.